A volunteer at a community garden, Aiko, has three things to put online: a plain information site, a small sign-up app, and a script that should run on a schedule. She uses Render and would rather describe each one in a sentence than configure it by hand.

All three kinds are supported by Render's official MCP server, offered in the Claude marketplace as the Render connector. It can create and deploy web services, static sites and cron jobs, which are scheduled tasks. Its tools for these include:

```
create_web_service
create_static_site
create_cron_job
update_static_site
update_cron_job
list_services
get_service
```

Aiko's information site corresponds to `create_static_site`, her app to `create_web_service`, and her scheduled script to `create_cron_job`. Later changes have `update_static_site` and `update_cron_job`, while `list_services` and `get_service` cover looking services up.